**Getting a total that covers the whole**

A figure taken from one page of results, or from a call with constraints applied, represents only that portion of the data. To be reported as a total it needs to come from an unconstrained source; otherwise it carries a partial label. Where a response includes a precomputed summary alongside the underlying rows, the rows are what get added up. Anthropic's Claude for Manufacturing plugin gives its skills these instructions in the shared file `absent-is-not-zero.md`.